Everything came up green when a beekeeping-supply shop test-installed the server for its customer-email agent, so the developer assumed the Helm values were complete. One line was missing, and the install gave no failure to reveal it.

The `cma-server` chart of self-hosted Claude Managed Agents on Kubernetes installs successfully without a `release` value. The cost comes later: the chart refuses every subsequent `helm upgrade`, even one that does nothing but change a setting.

Before the real install, the developer adds the line at the top level of `cma-server-values.yaml`:

```yaml
release: 1.2.3
```

The `1.2.3` is a placeholder for the version used as `TAG` when building the images, which is the version in the release archive's name after the `v`. The sandboxes chart also refuses `helm upgrade` without it, so the same line gets copied into `cma-values.yaml`.